Before writing a how-to guide for new hires, a sales enablement trainer wants the exact names of the actions Claude gains when the team's proposal software is connected.

The Claude marketplace listing for the AutoRFP.ai connector names seven tools:

- `get_project`
- `list_content`
- `list_content_usage`
- `list_projects`
- `list_requirements`
- `list_tags`
- `search_content`

Five of the names begin with `list_`, one with `get_` and one with `search_`. The trainer can copy them into the guide as written, beside the listing's account of what the connector is for: bringing live RFP, DDQ (due diligence questionnaire) and security questionnaire projects and the AI library into Claude. The guide should also tell new hires that the connector requires an AutoRFP.ai account.